**`last_poll_age_ms`**

`last_poll_age_ms` is the time since the last successful poll, reported in the `/healthz` body of a Claude Code self-hosted runner. The runner executes cloud sessions on your hosts in a self-hosted environment, in public beta on Team and Enterprise plans. The value also rises while the runner can't reach Anthropic. Alert on it, but don't use it in a liveness probe; keep that probe on the HTTP status code of `GET /healthz`.